**Three phrasings, one lecture excerpt**

A study app searches course lecture notes by rewriting each student question into several sub-queries and returning one list per sub-query. The best excerpt matches all of them, so Claude receives the same paragraph three times in a single tool result, and each copy counts as input.

The search tool should print each passage once, tag it with every query that returned it, and keep the label the model cites it by:

```
[notes-7] queries: "osmosis definition", "water across membranes", "tonicity"
<passage text>
```

A repeat should not be swapped for a pointer such as "already shown above", because the model may search again or drop facts it needed. Results from earlier turns stay as they are. If repeats are only a small share of input tokens, the change is not worth making.